**If-then card: limits, second waits and short budgets in a Claude API latency search**

The word "limit" has several meanings in a measured latency search, which weighs many changes to a Claude API workload on an eval. A *change* can be a limit that ends some tasks. The *second wait*, a waiting time tracked beside the chosen metric, can have a limit on it. The *cost limit* caps spending per task.

**If the change under test is itself a limit**, do not demand a shorter wait on the chosen metric. Mark it "kept" on three pieces of evidence: quality held, the number of tasks it ended, and the new worst case.

**If a change breaks the limit on the second wait by more than the noise**, mark it "dropped". The same status applies when it misses the quality bar by more than the noise.

**If a change measurably worsens what it was meant to improve**, it is dropped as well. Whatever the status, write one line giving the reason.

**If a change moved the second wait**, note it, because that protects the change when the measuring budget runs short.

**If the budget cannot hold every combination of changes on every configuration carried forward** (a configuration being a model, effort and thinking setting), cut in a fixed order:

1. Reduce the changes. Keep those with the largest measured effects and any that moved the second wait.
2. Only then reduce the configurations. Keep the best candidate for each of the two results: fastest at no more than today's cost, and fastest within the cost limit.